**Q: Surely an Admin API key can do anything, including inviting someone to our Claude Console organization? Show me the Python.**

Invites are an exception by default. Inviting a member counts as a sensitive action, and a Claude Console organization accepts only an access token with the `org:admin` scope for those unless that default has been changed. Export the token as `ANTHROPIC_AUTH_TOKEN`, and unset `ANTHROPIC_API_KEY` so that the SDK doesn't send the key in its place. Then call the Admin API:

```python
client = anthropic.Anthropic()

invite = client.organization.invites.create(email="user@example.com", role="developer")

print(f"id: {invite.id}")
print(f"email: {invite.email}")
print(f"status: {invite.status}")
print(f"expires_at: {invite.expires_at}")
```

You supply the address and the organization role. The invite that comes back has an `id`, `email`, `status` and `expires_at`. Claude Enterprise organizations follow the User management samples instead.